**Anthropic's IP addresses page and custom connectors**

Anthropic's IP addresses page lists the outbound ranges to allow when a custom connector's server sits behind a firewall. A custom connector is a remote Model Context Protocol (MCP) server added to Claude by its URL, and Claude connects to it from Anthropic's infrastructure on port 443. Allowing those outbound ranges through the firewall lets Claude reach the server.